**Which Rust method archives, deletes or removes an organization resource**

The verb depends on the resource in the Anthropic Rust SDK. Invites, organization users and workspace members are taken away with an HTTP `DELETE`; the method is `delete` for invites and `remove` for users and members. Federation rules, service accounts and workspaces cannot be deleted through a `delete` method under `client.organization()`. For those three, a `POST` to the `/archive` path returns the `FederationRule`, `ServiceAccount` or `Workspace`, and the method is named `archive`.

```rust
client.organization().invites().delete(invite_params).await          // InviteDeleteParams
client.organization().users().remove(user_params).await              // UserRemoveParams
client.organization().service_accounts().archive(account_params).await // ServiceAccountArchiveParams
```